A backend lead named Tomás suspects that someone took the `vendor` directory out of his repository's security scans. He knows the scan configuration was edited, but he can't tell whether the edit concerned directories or only the branch.

In the Claude Compliance API feed at `GET /v1/compliance/activities`, a change to a repository's scan settings in a Claude Security scan project appears as `claude_security_scan_project_asset_updated`. Its optional `updated_fields` array names the settings whose value changed. Examples are "branch", "base_paths" (directories that are scanned) and "exclude_paths" (directories left out). An excerpt might read:

```json
{
  "type": "claude_security_scan_project_asset_updated",
  "scan_project_id": "spj_...",
  "updated_fields": ["exclude_paths"]
}
```

Seeing "exclude_paths" tells Tomás that the set of left-out directories changed. Any script he writes must allow for two other cases: the list can be empty, and because the field is optional it can be missing.